**Q: From a Claude Code session on our self-hosted runner, I asked Claude to start another session in an Anthropic-hosted environment, and the tool call got refused. We use the self-hosted Agent Proxy. Did I misconfigure something?**

That refusal is expected. With the self-hosted Agent Proxy, Anthropic refuses some built-in session tool calls that send work outside the session's environment, and starting a session in an Anthropic-hosted environment is one example. The self-hosted Agent Proxy is the public beta proxy that you run in your own network, and it checks a session's requests with Anthropic before it forwards them. If you have workflows in which a session hands work to another environment, check them against this limit before you move those sessions behind the proxy.